**I usually put `cache_control` on the last message. Same for a warm-up request?**

Not for this one. In a Claude API pre-warm request (`max_tokens: 0`), the marker belongs on the last block that the real request also contains, which is the system prompt or the tool definitions:

```json
"system": [
  {"type": "text", "text": "<large shared prompt>", "cache_control": {"type": "ephemeral"}}
]
```

Keep it off the placeholder user message. Avoid top-level automatic caching here too, because it would key the cache to the placeholder, which real requests don't share. The placeholder can be any string that isn't just whitespace, for example `"warmup"`. It is read during prefill and never answered.